**Which Delete File request fits your platform?**

The Claude API's Delete File call has curl forms for four platforms: the direct API at `api.anthropic.com`, Claude Platform on AWS, Google Cloud (Anthropic managed) and Microsoft Foundry. Each form uses `-X DELETE`, a URL that ends in `/v1/files/$FILE_ID` and the header `anthropic-version: 2026-10-21`. The base URL and the authentication change from one platform to the next. The direct API takes the key in `Authorization: Bearer $ANTHROPIC_API_KEY`. The three cloud forms follow.

**Claude Platform on AWS.** Choose this form when you hold AWS credentials. The request is signed with AWS SigV4, and a header names the workspace.

```bash
curl https://aws-external-anthropic.$AWS_REGION.api.aws/v1/files/$FILE_ID \
    -X DELETE \
    -H 'anthropic-version: 2026-10-21' \
    --aws-sigv4 "aws:amz:$AWS_REGION:aws-external-anthropic" \
    --user "$AWS_ACCESS_KEY_ID:$AWS_SECRET_ACCESS_KEY" \
    -H "x-amz-security-token: $AWS_SESSION_TOKEN" \
    -H "anthropic-workspace-id: $ANTHROPIC_AWS_WORKSPACE_ID"
```

**Google Cloud (Anthropic managed).** Here the project and the workspace sit in the URL path, and the bearer token is an access token printed by gcloud.

```bash
curl https://claude.googleapis.com/v1/projects/$ANTHROPIC_GOOGLE_CLOUD_PROJECT/locations/global/workspaces/$ANTHROPIC_GOOGLE_CLOUD_WORKSPACE_ID/invoke/v1/files/$FILE_ID \
    -X DELETE \
    -H 'anthropic-version: 2026-10-21' \
    -H "Authorization: Bearer $(gcloud auth application-default print-access-token)"
```

**Microsoft Foundry.** The host starts with the Foundry resource name, the path begins with `/anthropic`, and the key travels in an `api-key` header.

```bash
curl https://$ANTHROPIC_FOUNDRY_RESOURCE.services.ai.azure.com/anthropic/v1/files/$FILE_ID \
    -X DELETE \
    -H 'anthropic-version: 2026-10-21' \
    -H "api-key: $ANTHROPIC_FOUNDRY_API_KEY"
```

The credential points to the form: an Anthropic API key as a bearer token for the direct API, a SigV4 signature for AWS, a gcloud token for Google Cloud, and an `api-key` header for Foundry.